A freelance developer has taken over an Unreal project that embeds Zoom meetings, and two credential fields in the configuration are blank. He has access to the client's Zoom Marketplace account but does not know where to look.

The Unreal Meeting SDK environment variables reference in the partner-built Zoom plugin (GitHub repository anthropics/knowledge-work-plugins) identifies both values. `ZOOM_SDK_KEY` is the SDK signing identity, and `ZOOM_SDK_SECRET` is the server-side signing secret. Each is marked as required, so neither can stay empty.

Both live in the same place: Zoom Marketplace -> Meeting SDK app -> App Credentials. He opens the Marketplace, selects the client's Meeting SDK app, and reads the two values under App Credentials. The same reference says to keep signing logic outside the Unreal client and to avoid committing secrets, which applies to the secret he has just copied.